**We run ActiveCampaign. I figure crm-manage in Windsor.ai for CRM edits every CRM the plugin supports, so ours is covered?**

Not according to how the skill is described. The crm-manage skill in the Windsor.ai for CRM plugin for Claude makes confirmed changes in four CRMs through Windsor.ai: HubSpot, Salesforce, Pipedrive and GoHighLevel. ActiveCampaign and Zoho CRM are absent from that list, although the plugin's crm-insights skill reports on both. Examples of what crm-manage does include creating and updating HubSpot contacts, companies, deals, tasks and notes, and associating records with one another.